**Q: Our company is joining an MCP working group. Does the antitrust policy only cover the big formal meetings, and since when has it applied?**

It reaches well beyond formal meetings. The Model Context Protocol (MCP) Antitrust Policy has been effective since September 29, 2025, and it applies to MCP meetings, working groups, interest groups, and any other project forum where competitors may be present. A working group is named explicitly, so your representatives are covered when they take part in one. Interest groups are named as well. For any other kind of project forum, the deciding question is whether competitors may be present. If they may be, the MCP Antitrust Policy applies there too.